`allowed_domains` lists intersect and `blocked_domains` lists union when several agents' web tool settings apply to one call in a Claude Managed Agents multiagent session (beta). The lists involved belong to the roster agent making the `web_search` or `web_fetch` call, to every agent that called it, and to the coordinator, the agent that delegates the work. An allowed domain has to appear in every allow-list that applies. A blocked domain has to appear in only one block-list to stay blocked for the roster agent.